The go-live checklist for a podcast show-notes service has a single item: "storage works." Its author wants to turn that into steps a colleague can actually verify.

Enterprise Frontier Safeguards (EFS), in beta on Claude Models on Google Cloud (Anthropic managed), calls for two independent confirmations and a wait:

- Send test requests with the new workspace's ID and no sensitive data, then confirm new objects under `safeguards-data/slab/` in the organization's folder of the bucket. These are Sealed Safety Data and reveal nothing about Transcripts or Safety Cases.
- On the Claude Console's Workspaces page, select the workspace and confirm that **Cases, transcripts** under **Data retention** shows the bucket.
- Let 10 minutes pass after the first new object arrives.

Real traffic waits for all three. If the field is missing or wrong, or another workspace already writes to the bucket, the Anthropic account team comes first.